**A headless Claude Code run rejected a call with source "config"**

*Q: My `claude -p` job logged a rejection with `source` set to `"config"` right after the classifier blocked several calls. I assumed that means one of my deny rules fired. Right?*

Not necessarily. After repeated blocks by the auto mode classifier, Claude Code shows a prompt. A non-interactive `-p` run started without `--permission-prompt-tool` has nobody to answer it, so Claude Code denies the call. The resulting `claude_code.tool_decision` OpenTelemetry event reports `decision` as `"reject"` and `source` as `"config"`, and it carries no `classifier_verdict` attribute.

A call refused by a deny rule also lacks `classifier_verdict`, and no attribute on the event names the rule or setting responsible, so `"config"` alone can't tell you a rule matched.